AI implementation champions, in Anthropic's Enterprise AI Transformation Guide for Life Sciences, are people at every level whom an organization identifies and empowers beyond its AI steering committee. They come in four kinds: respected managers who influence their peers, technical experts who understand both legacy systems and AI, early adopters who bring energy, and thoughtful skeptics whose questions surface real risks. The guide says to give them extra training, direct access to leadership, and recognition that makes their advocacy visible across the organization.